**Can the server redirect, set a cookie or compress its answer?**

None of the three works with Inference hooks, the Claude Enterprise feature in which an AI security server allows or denies governed requests. Anthropic won't follow a redirect, pays no attention to cookies, and requires the reply uncompressed. It also stops reading at 64 KiB. Within that size the server has room to add properties of its own next to `action`, `deny_reason` and `reference_id`, because Anthropic skips any field it doesn't know in the verdict body.